**Q: I forgot to put `$ARGUMENTS` in my skill. I assume the text I typed after the skill name just gets thrown away?**

It isn't lost. When you invoke a Claude Code skill with arguments and no placeholder in the skill's content receives one, Claude Code appends `ARGUMENTS: <your input>` to the end of the skill content, so Claude still sees what you typed.

Three things count as placeholders here: `$ARGUMENTS`, an indexed form such as `$1`, and a named argument. The test is whether a placeholder receives an argument, not merely whether one exists. With no argument at its position, only a named placeholder counts as receiving one; an indexed one doesn't.